Designing a handout can lead Claude to add something that the lesson did not originally contain. Any such addition has to be written into the plan and into the content file `lesson.json` first. The underlying rule is that, apart from decoration, material for students to read or use may appear on a page only when the file contains it. Anthropic's `k12-lesson-plan-creation` skill sets this out among the checks Claude runs before handing materials over.